A project that has no recorded Claude API usage has no numbers showing whether its prompts are being cached. The missing evidence can be generated on demand. A developer writes a scratch script in the same stack as the project, has it submit a typical request, and then has it submit a byte-identical copy. Setting the usage from the first response beside the usage from the second reveals whether prompt caching took effect. Such a script is called a cache probe. Because it spends real tokens and can trigger the project's tools, it needs approval before it runs.